An automotive supplier is writing the runbook for its internal code-review assistant. The draft assumes that Anthropic staff will keep looking at prompts and responses after the safeguards setup is finished.

That line needs changing. On Claude Models on Google Cloud (Anthropic managed), saving or creating an Enterprise Frontier Safeguards (EFS, in beta) workspace with your bucket makes the Claude Console turn Anthropic Human Review off for it. Anthropic Human Review is review of prompts and responses by a small, specialized team at Anthropic, and under EFS it is always off.

After the change takes effect, that team stops reviewing the workspace's new prompts and responses. Reviewing Safety Cases then falls to the supplier's own people, so the runbook should name reviewers before anyone clicks save.